An MCP client that restarts or loses its connection picks its event subscription back up by subscribing again and passing the cursor it saved. The server may be unable to continue from that saved position, and in that case it says so, so the missing events don't go unnoticed. The signal that the MCP Events extension (Beta) uses for skipped events is `truncated: true`.